Devkind's Search Quality Rater, a plugin in the Claude plugin marketplace, covers three parts of Google's Search Quality Rater Guidelines when it evaluates content. Its listing names them as "E-E-A-T, Page Quality, and Needs Met ratings". According to that listing, the evaluation comes with structured scoring and with cited rationale, so the scores are accompanied by reasoning that includes citations.